**Giving a Claude Managed Agents researcher web access and deeper effort**

Research that involves weighing findings calls for two things: tools that reach the web and a higher effort level. Claude Managed Agents takes the first as `web_search` and `web_fetch` entries in the `configs` list of an `agent_toolset_20260401` tool, and the second as `"effort": "high"` in the `model` object. In the Anthropic Python SDK (0.118.0 or later), both go into `client.beta.agents.create` along with the beta header:

```python
import anthropic

client = anthropic.Anthropic()
researcher = client.beta.agents.create(
    name="standards_researcher",
    description="Finds NGSS standards for a science topic.",
    model={"id": "claude-sonnet-5-5", "effort": "high"},
    system="Given a unit topic and grade level, use web search to find target standards.",
    tools=[{"type": "agent_toolset_20260401",
            "configs": [{"name": "web_search"}, {"name": "web_fetch"}]}],
    betas=["managed-agents-2026-04-01"],
)
```